Academic, NIH and industry-sponsored trials may each get differently worded confidentiality language, since the statement on the protocol's title page is to be adapted to the type of sponsorship. Its job is to declare the protocol document confidential, and the sample wording calls the protocol and all information relating to it the confidential and proprietary property of the sponsor. This instruction to Claude is part of the Step 2 Clinical Protocol Foundation subskill of the clinical-trial-protocol skill for Claude Code in anthropics/healthcare.